Async tools that cost money or change something should be safe to call twice. On the Claude Messages API, a call becomes async when the application answers it with `status: "running"` and sends a late result afterward. In rare cases, Claude doesn't use the late result and calls the same tool again. The application can handle the repeat without starting the work again, for example by returning the job that is already running or the result it stored.